Colleagues without access to a dashboard's underlying connectors can still see current numbers when they open it, provided it has been shared with them in a particular way. What reaches them are the results of queries the person sharing has approved, and running any other query with that person's access is not possible. Anthropic released this capability in beta in Claude Data, formerly Claude Dashboards, and calls it live sharing.